`SDKInformationalMessage` is the form in which a hook's `systemMessage`, a message meant for the user, can surface in the Claude Agent SDK message stream. This holds on Claude Code v2.1.227 or later, and whether it happens depends on the hook event. Because it isn't guaranteed for every event, an application that must reliably see hook decisions should log them separately or use a dedicated output channel.